**Memory stores compared across four Code with Claude workshops**

A memory store gives a Claude Managed Agent persistence across sessions. Four workshops in Anthropic's GitHub repository anthropics/cwc-workshops use one, each for a different purpose.

| Workshop | Directory | Role of memory |
|---|---|---|
| Agents That Remember | `agents-that-remember/` | The main topic |
| Ship Your First Managed Agent | `ship-your-first-managed-agent/` | Team history plus the agent's own notebook |
| Deal Desk | `production-ready-agent/` | Lessons from prior deals |
| The Research Desk | `research-desk/` | A shared memory store |

*Agents That Remember* opens with a Managed Agent that is visibly amnesiac from one session to the next. Memory primitives arrive one at a time: a memory store comes first, followed by the Dreaming Service, which consolidates past transcripts. The workshop describes the arc as "goldfish to colleague" in 45 minutes.

In *Ship Your First Managed Agent*, memory is the third of four stages in building an SRE (site reliability engineering) agent. Before it come a single agent with a runbook Skill and custom tools, and then a multiagent setup in which an incident commander has an investigator thread per page. File output follows it, in the form of a downloadable postmortem PDF.

*Deal Desk* puts a chat-first UI over a multi-agent M&A research team. Its coordinator reads the prior-deal lessons, delegates to four parallel research sub-agents, reaches Linear via MCP (Model Context Protocol) and emits a graded investment thesis. The UI streams every event and gated tool call.

*The Research Desk*, which researches SEC filings, places its shared store alongside sub-agent specialists, an edgartools Skill, outcome-graded scorecards and a weekly memo deployment.